**Renewing an MCP tunnel certificate by hand on Helm**

If the server certificate of a Claude Enterprise MCP tunnel expired or didn't renew, and the setup component is its issuer, a Helm operator can trigger the renewal with a one-off Job. These commands use the install name `mcp-tunnel`:

```bash
kubectl -n mcp-tunnel create job renew-now --from=cronjob/mcp-tunnel-cert-renew
kubectl -n mcp-tunnel wait --for=condition=complete job/renew-now --timeout=120s
kubectl -n mcp-tunnel logs job/renew-now
kubectl -n mcp-tunnel delete job renew-now
```

The log is read before the delete step so that the result is visible. The temporary Job, `renew-now`, is built from the CronJob `mcp-tunnel-cert-renew`.